Filing a patent suit can cost an entity its patent licenses in the Anthropic Terraform project. If it alleges direct or contributory patent infringement by a contribution or by the Work (the product owned or managed by Anthropic, PBC that received the contribution), the patent licenses the agreement granted it for that contribution or Work end on the filing date. A cross-claim or counterclaim in a lawsuit also triggers the rule, which is found in section 3 of the project's Individual Contributor License Agreement (CLA) v2.2.